`response.body()` is the access point for the content of a binary `HttpResponse` in the Anthropic Java SDK. Call it inside a try-with-resources block around the download. Pass it to `Files.copy` to save a file, or call `transferTo(outputStream)` on it to write into any `OutputStream`.

```java
try (HttpResponse response = client.files().download(params)) {
    Files.copy(
        response.body(),
        Paths.get(path),
        StandardCopyOption.REPLACE_EXISTING
    );
} catch (Exception e) {
    throw new RuntimeException(e);
}
```

`params` identifies the file to download, and `path` is the local destination.